**Q: Where do env vars go in claude-code-action v1? I had them in `claude_env`.**

They move to the `settings` input, written as JSON with an `env` object. Claude Code Action v0.x took environment variables through `claude_env` as one `NAME: value` line each:

```yaml
- uses: anthropics/claude-code-action@beta
  with:
    claude_env: |
      NODE_ENV: test
      CI: true
```

In v1.0, `claude_env` is deprecated, and the same variables are set this way:

```yaml
- uses: anthropics/claude-code-action@v1
  with:
    settings: |
      {
        "env": {
          "NODE_ENV": "test",
          "CI": "true"
        }
      }
```

Each variable becomes a key inside `env`. In the migration guide's example the values are quoted JSON strings, so the bare `true` from the v0.x version appears as `"true"`.